**Q: When I give a Claude custom connector my API key, do I type "Bearer" in front of it myself?**

Not if you pick the Bearer option. After choosing "API key" as the sign-in method for a custom connector (Claude's link to a remote MCP server), paste the key and select how to send it under Send as. "Authorization: Bearer" adds "Bearer" for you, so paste only the key. If the server expects another prefix, such as "Basic," choose "Authorization (no prefix)" and include the prefix yourself along with the key. This works the same on Pro and Max plans and for Team and Enterprise setup. On Team and Enterprise plans, everyone who uses the connector reaches the service with that same key, so use one limited to what members should access.